# Schema note: a table for storing `external_key` events

A team wants a database table for customer-managed encryption key (CMEK) events from organization webhooks, a beta feature of the Claude API. This SQL is the version they settled on:

```sql
CREATE TABLE key_events (
  event_id        TEXT,  -- id
  first_sent_at   TEXT,  -- created_at
  event_type      TEXT,  -- data.type
  external_key_id TEXT,  -- data.id
  organization_id TEXT   -- data.organization_id
);
```

**Why `first_sent_at`.** The draft called this column `failed_at`. But `created_at` is when Anthropic first tried to send the event, not when the key failed or recovered. Values can have fractional seconds, such as `2026-11-20T09:14:07.482913Z`.

**Why no workspace column.** `data` contains just `type`, `id` and `organization_id`. One key can serve several workspaces, so the event names none.

**Why no alternation constraint.** Either event can be missed. Two `external_key.failed` rows in sequence are legitimate, and so is an `external_key.recovered` row with no failure before it.

**What follows each stored event.** After the handler returns `2xx`, a job calls `POST /v1/organizations/external_keys/{external_key_id}/validate` with `data.id`, using an Admin API key or an `org:admin` token. On `failure`, it does what the `error` message says and validates again if the message says to try again. Other messages go to CMEK troubleshooting.

On `success`, the job continues, because validation tests at most one workspace and the key management service might refuse the rest (an AWS key policy that lists workspaces is one such case). It lists workspaces with `include_default=true`, selects those with the key's ID in `external_key_id`, and sends each a Messages API request with an API key that can act there.